Kubernetes Operations, the example skill in the enterprise-devops sample plugin (from the plugin-dev advanced plugin example in anthropics/claude-plugins-official), is written to work with that plugin's own kubernetes MCP server. It shows three calls: `k8s_list_pods` takes a namespace, `k8s_get_logs` takes a pod and a container, and `k8s_apply_manifest` takes a file.

```javascript
const pods = await tools.k8s_list_pods({ namespace: 'default' })
const logs = await tools.k8s_get_logs({ pod: 'api-xyz', container: 'app' })
const result = await tools.k8s_apply_manifest({ file: 'deployment.yaml' })
```